**What should go into the style guide I upload to Claude?**

*I'm putting together a brand document so that everything Claude designs for us looks consistent. I've listed our colors so far. What else belongs in there?*

A brand guidelines document for Claude can cover four areas:

- **Typography:** fonts, sizes and weights.
- **Color palette:** hex codes, plus when to use each color.
- **Spacing rules:** margins, padding and hierarchy.
- **Aesthetic direction:** mood, style and design principles.

Check that your color list has exact hex codes and usage notes, then add the other three areas. These specific details are what Claude relies on to maintain visual consistency in the materials it creates for you.